**Done with admin tasks in Anthropic's `ant` CLI (signed in under an `admin` profile, token in `ANTHROPIC_AUTH_TOKEN`). Is closing the terminal enough cleanup?**

No. Closing it undoes only the environment variables, and `admin` remains the active profile, the stored sign-in used by commands that name none.

If you have another profile, reactivate the one that was active before. The `admin` credential stays on disk, so log it out if your next admin session won't need it. That revokes its tokens on the server and deletes the credential:

```bash
ant profile activate default   # if default was active
ant auth logout --profile admin
```

With no other profile, run `ant auth logout --all`, which revokes the tokens and removes every profile and credential.

Then close the shell, or unset `ANTHROPIC_AUTH_TOKEN` and set `ANTHROPIC_API_KEY` again if you use it.